A figure of 100+ hours per month freed for higher-value work is what Anthropic reported for one of its marketing groups on January 26, 2026. The hours came from having Claude write scripts for influencers and podcasts. The group in question was Influencer Marketing, cited in an article from the "How Anthropic uses Claude" series as an example of results across the company's marketing organization.